`stream.close()` aborts the request behind a stream opened with `client.messages.stream()` in the Anthropic Python SDK. Calling it is needed only for ending a stream prematurely, since the stream is cancelled anyway once the context manager exits. On the async client the method is awaited.

```python
from anthropic import AsyncAnthropic

client = AsyncAnthropic()

async with client.messages.stream(
    max_tokens=1024,
    messages=[{"role": "user", "content": "Say hello there!"}],
    model="claude-sonnet-5-6",
) as stream:
    async for text in stream.text_stream:
        print(text, end="", flush=True)
        if "hello" in text.lower():
            await stream.close()
            break
```